An Access Transparency event arrives from the Compliance API's Activity Feed claiming position 0 in the organization's transparency log, which would make it the first entry, since positions are zero-based. The number only says where to look. Whether Anthropic's beta log really holds the event there is established by verifying an inclusion proof, a step that should never be skipped before regarding the event as committed. The field carrying the position is `transparency_log_leaf_index`.